Only one tier of the `docket-watcher` template in Anthropic's anthropics/claude-for-legal repository is exposed to court filings, whose text a filer controls. That tier reaches dockets through read-only trellis and courtlistener connectors, holds no tools beyond `Read` and `Grep`, and hands back its findings as length-capped, schema-validated JSON. The other two tiers of this Claude Managed Agent do not touch filings. The tier with this job is called `docket-reader`.